On Amazon Bedrock and on Claude Models on Google Cloud (Google managed), the organization is the only boundary around a cached Claude prompt prefix. Move the same application to Microsoft Foundry, Claude Platform on AWS, or the Claude API, and a second boundary appears, because a prefix cached in one workspace is not available to another workspace. That extra boundary is called workspace isolation. The rule that keeps one organization's entries away from every other organization, identical prompts included, is called organization isolation in Claude's prompt caching.